A QA analyst has a short slot before a demo of an Android app for virtual museum tours. He wants a few hands-on tests that show whether the video basics work at all.

The Video SDK Android runbook in the partner-built Zoom plugin, kept in Anthropic's `anthropics/knowledge-work-plugins` repository, calls these "Quick Probes." There are three:

- Token issuance and the join flow succeed once end-to-end.
- Audio/video publish-subscribe operations, that is, sending and receiving streams, complete with the expected callbacks.
- Leave/rejoin works without leaked listener or stream state.

He can get a session token issued and join once, then exercise audio and video while watching for the expected callbacks, then leave and come back to see whether any listener or stream state has leaked. The probes come after the runbook's five confirmation steps, and its fast decision tree follows them with causes for common symptoms.